**Q: I'm starting out with the Zoom Video SDK in a browser app. How do I set up the client, and where does debug mode come in?**

The Video SDK Web example in the testing guide of the Zoom plugin for Claude (Anthropic's knowledge-work-plugins repository) does it in three steps. It creates a client with `ZoomVideo.createClient()`. It awaits `client.init()` with `'en-US'`, `'CDN'` and an options object in which `enforceMultipleVideos`, `stayAwake`, `patchJsMedia` and `leaveOnPageUnload` are all `true`. Finally, it turns on debug mode with a separate call, `ZoomVideo.setLogLevel('debug')`.

```javascript
const client = ZoomVideo.createClient();

await client.init('en-US', 'CDN', {
  enforceMultipleVideos: true,
  stayAwake: true,
  patchJsMedia: true,
  leaveOnPageUnload: true,
});

// Enable debug mode
ZoomVideo.setLogLevel('debug');
```

In this example, `setLogLevel` is called on `ZoomVideo` itself and not on the `client` object.